A security engineer at a mid-sized firm is assigned to close weaknesses in an application older than his career. He notices odd-looking routines throughout it and learns that earlier developers added some of them to satisfy regulators. A careless fix could remove one.

Anthropic's code modernization page names this use of Claude Code "Security and compliance updates." It says teams use Claude Code to identify and patch vulnerabilities while maintaining regulatory compliance patterns embedded in legacy systems. A vulnerability is a flaw an attacker could exploit; an embedded compliance pattern is a way of meeting regulations that is built into the old code itself. Anthropic's description joins two requirements: security flaws are found and patched, and the existing compliance patterns stay in place. That pairing is the engineer's situation, since his fixes must leave those routines doing their job.